Text watermarking by Anthropic applies to the text that supported Claude models generate; the watermark travels in that generated text. Its presence does not alter what the text means, does not lower or raise its quality, and does not affect how easily a person can read it. An explanation, email draft, or set of instructions from a supported model keeps all three properties unchanged.